**Prompts in place of trained components in "Knowledge graph construction with Claude"**

The Claude Cookbook guide "Knowledge graph construction with Claude" replaces each stage of a traditional graph-building pipeline with a prompt to Claude. The older approach required a named-entity recognizer trained on your domain, a trained relation classifier, and hand-written entity-resolution heuristics for merging duplicate names, and all three had to be maintained as the data shifted. In the guide, entities and relations are extracted from arbitrary text with no training data.